A "massive difference" in output over the next couple of years was the prediction for research organizations that successfully empower their teams to use agentic tools. The forecast came with a warning that getting there is difficult and that areas such as IT governance may need substantial change. Professor Daniel MacArthur of the Garvan Institute offered both the expectation and the caution in a Q&A with Anthropic about Garvan's use of Claude.